Mac users who wanted Claude Desktop to fill the screen got two ways to do it on 2026-08-11. One was the keyboard shortcut that macOS uses as standard for full screen. The other sat in the app's View menu, under the names Enter Full Screen and Exit Full Screen. Both came with Claude Desktop v1.28929.0, among its general changes.